# Code review: a Redis session store for a Python Agent SDK app

This pull request adds `MyRedisStore`, a `SessionStore` adapter that mirrors Claude Agent SDK (Python) transcripts to Redis. Its constructor takes a pre-configured `client` and a key `prefix`. The submitted test and options were:

```python
@pytest.mark.anyio
async def test_my_store_conformance():
    await run_session_store_conformance(MyRedisStore)

options = ClaudeAgentOptions(session_store=store, enable_file_checkpointing=True)
```

**Choice of test: approved.** `run_session_store_conformance`, imported from `claude_agent_sdk.testing`, is the SDK's own conformance suite, and it asserts the contract for `append`, `load` and the optional methods. This adapter omits `list_subkeys`, which is fine for the test run, as tests for unimplemented optional methods skip by themselves. Remember `pip install pytest` wherever the test runs.

**Factory argument: change required.** The suite expects something it can call with no arguments, once for each contract. The bare class qualifies only if its constructor needs nothing, and this one needs a client. Wrap it in a lambda.

**Isolation: change required.** Contracts share session keys, so a fixed prefix would let one contract's data show up in the next store. Each call must yield empty storage. A unique key prefix does that, and so would a fresh in-memory fake or a new test database. Here `client` is your Redis client and `unique_prefix()` is your own helper that returns a new string each time:

```python
@pytest.mark.anyio
async def test_my_store_conformance():
    await run_session_store_conformance(
        lambda: MyRedisStore(client, prefix=unique_prefix())
    )
```

**Options: change required.** The SDK throws at startup when `enable_file_checkpointing` is combined with a store. File checkpointing puts its file backups directly on local disk, and the SDK doesn't mirror them to the store. Remove one of the two options:

```python
options = ClaudeAgentOptions(session_store=store)
```